**We're moving from Claude Sonnet 5 to Claude Sonnet 5.6. The medicine dosing text in our system prompt is the same for every model, right?**

No, you need to swap it. The medication dosing block, Anthropic's `<medical_guidance>` system prompt text for questions about medicine doses, is written per model.

One shared block covers nine models: Claude Fable 5.1, Claude Fable 5, Claude Opus 5.5, Claude Opus 5, Claude Opus 4.8, Claude Opus 4.7, Claude Opus 4.6, Claude Sonnet 5.5 and Claude Sonnet 5. A move within that group keeps the same text.

Claude Sonnet 5.6 has its own separate block, and so do Claude Haiku 5.5, Claude Sonnet 4.6 and Claude Haiku 4.5. For your migration, replace the shared block with the Claude Sonnet 5.6 one, copied exactly.